**Presumably the repo token sits in an env var or git config inside the Claude Managed Agents sandbox, so a script the agent writes could print it?**

It isn't in the sandbox at all. The `authorization_token` on a `github_repository` resource is never placed inside the container. When the agent runs `git pull` or `git push`, or makes GitHub REST calls against the attached repository, the traffic is routed through a git proxy on Anthropic's side. That proxy adds the token after the request has left the sandbox.

Because injection happens outside the container, code running inside it cannot read or exfiltrate the token, and that includes anything the agent writes itself. The token is also never echoed in API responses.